"About a week" is all a sheet-metal supplier wrote about delivery. The same reply never mentions the quality clauses and gives prices as bare numbers. A production planner reading it wants to know what she can safely count on.

When Claude ingests such a bid with the supplier-quote-request skill of the Claude for Manufacturing plugin, it fills none of these gaps. "About a week" is not a lead time measured from a named event, so the words are kept and the split lead-time fields are left null. Silence on the quality clauses is recorded as `not_stated` and is never treated as acceptance. A currency that the supplier did not state is null and is never assumed.

All three follow the skill's rule "Map, never normalise": the bid record holds what the supplier stated.